**We strip thinking blocks before every Claude API call. Do the compaction rules about thinking affect us?**

No. Those rules matter only when two things are true together: you send thinking blocks back to a model with preserved thinking, and you keep turns after the compaction block (or after your own summary or cut). Preserved thinking means the model checks earlier thinking blocks against the conversation that produced them. Kept turns are the ones that follow the block, and they come from two places: recent turns you left out of the compaction request, or turns that arrived while the API was writing the summary in the background. If you later start returning thinking in such turns, the rules apply. Compaction with preserved thinking is in beta, under the `compact-2026-09-04` header.